**Prefix check failures and the 400 error**

A prefix check failure on Claude Platform means that the content before a returned thinking block no longer matches, or that a block between others was omitted or moved. It does not always produce a 400 error, because the outcome depends on the model with preserved thinking that receives the request. Claude Opus 5.6 returns a 400 error by default, while Claude Opus 5.5 only possibly does. Defensive code handles both the error and the case with no error.